**`--setting-sources user` in Claude Code**

Passing `--setting-sources user` makes Claude Code read neither the project's settings files nor its `.mcp.json`. It's one of the options to consider before running `claude -p` in a repository you didn't write, because such a run otherwise uses the project's settings-file hooks and connects its `.mcp.json` servers even when the folder was never trusted. In the SDK, the equivalent is setting `settingSources` without project settings.

```bash
claude -p --setting-sources user
```